An error partway through a Terraform run is not proof of deletion when the run touched a Claude API service account or federation resource. The beta `anthropics/anthropic` provider halts a plan, apply or destroy, and leaves those entries in state, whenever the login or federation profile in use can't see them. Silencing the failure with `terraform state rm` is the wrong move. What the credential lacks is the `org:admin` scope.